A small brewery's developer has one Claude API key and a freshly installed agent server for batch-planning. He put the key in the planning app's settings, and he wonders whether the server should have it instead.

It should. In self-hosted Claude Managed Agents, a Claude API key can act as the inference credential: the secret that the server holds to authenticate its model calls to the inference provider, which is the Claude API by default. The planning app is an application, and applications don't need the inference credential. Its requests to the brewery's server are authenticated by a different credential, the server API key, which setup generates.

| Connection | Credential | Holder |
| --- | --- | --- |
| Planning app to your server | Server API key | The application |
| Your server to the Claude API | Claude API key as inference credential | The server |